**There's no `/data` directory on my VM, but the MCP tunnel proxy config points at `/data/tls.crt`. Should I rewrite those paths?**

Keep them, since they're container paths. For MCP tunnels on Claude Platform (research preview), Docker Compose mounts `./data` read-only at `/data`, and mounts the config file read-only at `/etc/mcp-gateway/config.yaml`. With `TUNNEL_DOMAIN` exported, generate the file like this:

```bash
cat > config/mcp-proxy.yaml <<EOF
listen_addr: ":8080"
log_level: info
shutdown_timeout: 30s
tunnel_domain: ${TUNNEL_DOMAIN}
tls:
  cert_file: /data/tls.crt
  key_file: /data/tls.key
routes:
  echo: http://hello-mcp:9000
EOF
```

That is the programmatic-access example. The manual example is identical except that it has no `shutdown_timeout: 30s` line. The `echo` route targets the sample MCP server, so swap in or add your own routes.